**Content-bound approval and lazy retrieval in SEP-2640**

Content-bound approval, in SEP-2640 (MCP Skills Extension proposal, created 2026-04-23, status Final), ties a user's approval of a skill to the entry's `resources` set, the list of file URIs with their digests and sizes. It does not bind to bytes the host has retrieved. This is why it is compatible with lazy retrieval, the practice of fetching files only when needed: a file fetched long after the approval is verified against the approved set at the time it is read.